**How to offer Claude a tool from Python**

These steps use the Anthropic Python SDK and the Messages API to make one tool available to `claude-opus-5-6`.

1. Set the `ANTHROPIC_API_KEY` environment variable. A client built with `anthropic.Anthropic()` picks up its key from there.
2. Write the tool definition with three fields: `name`, `description` and `input_schema`. The schema is a JSON Schema object that spells out which arguments Claude should supply when it calls the tool.
3. Put the definition in a `tools` array and send it in the same request as the user message.

```python
import anthropic

client = anthropic.Anthropic()

tools = [
    {
        "name": "create_calendar_event",
        "description": "Create a calendar event.",
        "input_schema": {
            "type": "object",
            "properties": {
                "title": {"type": "string"},
                "start": {"type": "string", "format": "date-time"},
                "end": {"type": "string", "format": "date-time"},
            },
            "required": ["title", "start", "end"],
        },
    }
]

response = client.messages.create(
    model="claude-opus-5-6",
    max_tokens=1024,
    tools=tools,
    tool_choice={"type": "auto", "disable_parallel_tool_use": True},
    messages=[
        {
            "role": "user",
            "content": "Schedule a 30-minute sync on Monday, March 30, 2026 at 10am.",
        }
    ],
)
print(f"stop_reason: {response.stop_reason}")
```

Listing a tool makes it available, and Claude then judges whether to call it. Two things inform that judgment: what the user asked for and what the tool's description says. In this example the request is about scheduling, and the description says that the tool creates calendar events.

The printed `stop_reason` shows the outcome. A value of `tool_use` means that Claude asked for the tool and is waiting for your program to supply a result.